`Schema is too complex for compilation.` calls for the same response as hitting the limit of 24 optional parameters in structured outputs on Claude Mythos Preview and models numbered 5.5 or lower: move parameters into `required` wherever possible. The change helps because each optional parameter roughly doubles a portion of the state space of the grammar compiled from the schema. A parameter that always has a reasonable default is a good candidate, since it can be required and Claude can write the default explicitly.